Some teams using Claude Managed Agents want a fresh sandbox launched for each session their agents run. With the beta self-hosted sandboxes feature, where tool execution happens on infrastructure you control, something must start those sandboxes. You have three options for that job: the SDK poller, a spawn script, or, if you run Kubernetes, Anthropic's Helm chart. This arrangement is called running one sandbox per session.